**An estimate built to the wrong revision goes back to design**

A geometry estimate read from one drawing revision cannot be used for a line that the intake form lists at a different one. In the claude-for-manufacturing plugin, that situation stops `quote-build` outright and sends the job back to the design step, `rfq-to-quote` step 7. The geometry estimate contract defines the trigger as a difference between two fields: the intake form line's `revision` and the estimate's `drawing_revision_priced_to`.